**Two Revenue Charts Compared: Stacked Area and Stacked Bar**

Anthropic's initiating-coverage skill, in the equity-research plugin of the `anthropics/financial-services` GitHub repository, requires two revenue charts in Task 4. One splits revenue by product and the other by region. They differ in how they stack data and in how they flag projected years.

| | By product | By geography |
|---|---|---|
| Chart type | Stacked area | Stacked bar |
| Drawing call | One `ax.stackplot` at `alpha=0.8` | Four `ax.bar` calls, width 0.6 |
| Series | Products A, B, C, D | North America, Europe, Asia-Pacific, Rest of World |
| Title | "Figure 3 - Revenue by Product/Segment (2020-2029E)" | "Figure 4 - Revenue by Geography (2020-2029E)" |
| File | `chart_03_revenue_by_product_stacked_area.png` | `chart_04_revenue_by_geography_stacked_bar.png` |

**Stacking.** The product chart hands `years` and all four series to matplotlib's `stackplot` together, along with labels and colors, on a 10x6 figure whose axes read "Year" and "Revenue ($M)". The geography chart builds its stack by hand. Each layer gets a `bottom` equal to the running total of the layers under it, so Asia-Pacific uses `bottom=np.array(north_america) + np.array(europe)`.

**Marking projections.** On the area chart, `ax.axvline` draws a dashed gray vertical line, at x=2024 in the example. The gray words "Projected →" appear just to the right of it near the top, at height `ax.get_ylim()[1]*0.95`. The bar chart has no such line and puts the signal in its x-axis labels, where projected years carry an "E":

```python
years_labels = ['2020', '2021', '2022', '2023', '2024',
                '2025E', '2026E', '2027E', '2028E', '2029E']
```

Those labels are tilted with `rotation=45, ha='right'`.